To render a Zoom meeting inside a particular element of a web page, pass that element as `zoomAppRoot` to `client.init()`, along with `language: 'en-US'`, and call `client.join()` afterwards. The client comes from `ZoomMtgEmbedded.createClient()`, and `ZoomMtgEmbedded` is imported from `@zoom/meetingsdk/embedded`. This sequence is the setup for the Zoom Meeting SDK's Component View as the Zoom plugin's Embed Meetings guide shows it.

```javascript
import ZoomMtgEmbedded from '@zoom/meetingsdk/embedded';

const client = ZoomMtgEmbedded.createClient();

await client.init({
  zoomAppRoot: document.getElementById('meetingSDKElement'),
  language: 'en-US',
});
```